**Real integrations for `get_calendar`, `query_metrics` and `send_slack_message`**

`get_calendar`, a mock tool in the Claude Agent SDK workshop (`anthropics/agent-sdk-workshop`, Python), can be connected to the Google Calendar API or Microsoft Graph. `query_metrics` can be backed by Datadog, Grafana or CloudWatch. `send_slack_message` maps to the Slack Web API, but it applies only if you added that tool yourself. Each appears among the tools suggested for swapping to a real API first.